Repairing the sales-funnel stage that loses the most prospects almost always costs less than launching a new campaign, and that stage is usually the most valuable finding a growth report can offer. Since it is not a headline number, it often ends up in a bullet halfway down, behind revenue and channel mix. Anthropic's growth-pulse skill, part of the small-business plugin, lists this burying as one of the failure modes in its gotchas file.